Why, a procurement lead asks the legal team, does a yearly software subscription deserve a closer look than a one-off purchase of consulting work at the same price?

The saas-msa-review skill, part of the commercial-legal plugin in Anthropic's claude-for-legal repository, gives its own answer. It says SaaS (software as a service) agreements have a distinct risk profile from one-time vendor contracts, for three reasons: "The dollars compound over renewals, the data accumulates, and the switching cost grows every month." A one-time contract is a single transaction, while a subscription repeats. The skill says it reviews with that in mind, and it adds a SaaS-specific overlay on the terms that bite hardest in subscription deals, on top of the team's standard playbook check.